# Worked example: connecting an orders API to Claude Tag through an authorization server

Priya, an organization Owner, wants Claude to call `https://api.example.com` using access tokens from her company's OAuth 2.0 authorization server. She opens **Federated agent access** under **Claude Tag** in admin settings, goes to **Authorization servers**, and enters the token endpoint `https://auth.example.com/oauth2/token`.

**First attempt.** She puts `https://api.example.com` in **Issuer URL**. The console replies: "The issuer URL must be an https URL on the same host as the token endpoint. Leave it empty to use the token endpoint as the audience." Her value is HTTPS, but its host is the API's host rather than `auth.example.com`. She could enter the issuer identifier her server uses on `auth.example.com`. The field is optional, though, so she clears it, which makes the token endpoint the audience.

**Second attempt.** A new message appears: "This organization has reached its limit of 5 registered gateways, which includes token endpoints". She finds a row in the **Gateways** table that nobody uses, removes it, and connects the server. Because she created a new access bundle in the dialog, she then chooses where it applies, since such a bundle applies nowhere until places are chosen.

**First test.** Priya sends a direct message to `@Claude` asking for a read from the API. Claude reports HTTP 403 with a reason beginning `request blocked: federated connections work only in agent sessions`. A direct message is a personal session, so the request was refused.

**Second test.** She starts a new thread in a Slack channel where the connection applies:

```text
@Claude call GET /openapi.json on https://api.example.com and tell me what the API offers.
```

She then looks in the authorization server's logs for the JWT bearer grant and in the API's logs for a request carrying the issued access token.